**My understanding is that Subtext is meant to use fewer tokens than just aiming a general agent at raw replay data. Is that right?**

Yes, that is what Subtext claims in its Claude marketplace listing. Subtext, a session replay product built for agents, gives the agent session tools that it calls directly: it can open a session, jump to a moment, and inspect and compare state. The listing says these tools are purpose-built so that agents traverse dense session data efficiently, "with fewer tokens than pointing a general agent at raw replay." That comparison is the vendor's own statement about its product.